**Q: Once the API wrapper is built and deployed, we're done with it, aren't we?**

No. The Claude for Manufacturing plugin's access ladder states the repercussion of Tier 3, a custom MCP wrapper over a vendor's documented API, as "you now maintain an integration." Vendor API version changes arrive without warning, and the wrapper's surface has to be re-tested against them. The ladder also warns that Tier 3 is where "an afternoon" becomes "a week" if the scope isn't held narrow, and its instruction is to hold it narrow by wrapping only the entities the skills need.